**The "send it once more, right away" rule**

This rule covers a Linked billing token refresh (Claude Platform OAuth, beta) that might have worked: a network drop after the request went out, or a `5xx` other than a `503` refusal (one with `retry-after` and a top-level `"type": "error"`). `auth.claude.com` must get the second request within 30 seconds of replacing the token. Count from your first send and allow travel time. Store and use only the new tokens if they come back. After any other response, no answer, or a missed deadline, don't resend the token; link the customer again.